An invoice-reconciliation script has Claude save intermediate CSV files while matching payments. On large batches the work is interrupted and resumed, and the resumed step cannot find the CSVs it wrote a minute earlier.

Those files live in a container, the sandbox in which the Claude API's code execution tool runs. The web tools' dynamic filtering gives responses a `container` too. In a manual loop, once a response has a `container`, send the last `container.id` received as `container` on every later request. Otherwise a turn resumed after `pause_turn` runs in a new container, and files written before the pause are gone. In Python:

```python
container_id = response.container.id
messages.append({"role": "assistant", "content": response.content})
response = client.messages.create(
    model="claude-opus-5-6", max_tokens=16000,
    messages=messages, tools=tools, container=container_id,
)
```

A later response may have no `container`; keep using the ID already held.